**Q: Do I always have to prompt Claude to get an interactive connector to open? I'd rather launch it myself.**

You can open a supported one from Claude's navigation without asking first, provided you see your library in the sidebar:

1. Open your library, and select "Artifacts" if you see tabs.
2. Select the connector's tile. If there is no tile, click "New" in the top right, then "More templates" or "More," and pick the connector.

Once it is open full page, work in it yourself or ask Claude about it in the box at the bottom. Opening from navigation is rolling out on the web and in Claude Desktop to accounts with the new Claude experience. Claude Mobile doesn't offer it yet.